Can an agent be defined with `claude-haiku-4-5-20251001` or `claude-sonnet-4-6` as its model? Both IDs are supported. So is the other Haiku entry, `claude-haiku-5-5`, and so are three further Sonnet entries: `claude-sonnet-5`, `claude-sonnet-5-5`, and `claude-sonnet-5-6`. These two Haiku and four Sonnet models are accepted by Claude Managed Agents (beta), in addition to its supported Fable, Mythos, and Opus models.